**Which Claude Code deployments can consult a second model mid-task**

Sessions that run on Amazon Bedrock, Google Cloud's Agent Platform, or Microsoft Foundry cannot have Claude call a second model for guidance through Claude Code's built-in consultation tool. Sessions on the Anthropic API can. So can those on Claude Platform on AWS or Claude Models on Google Cloud (Anthropic managed), provided Claude Code is at v2.1.300 or newer. The feature these provider limits apply to is the advisor tool, which is deprecated.